# Worked Example: Reading the MCP Release Calendar for 2027

A contributor wants to know when the next Model Context Protocol (MCP) specification arrives and when planning opens for later ones. The answers come from SEP-3398 (Release Cycle Updates), a process proposal created 2026-09-17 and accepted 2026-10-14.

**Step 1: find the starting point.** SEP-3398 gives July 28, 2026 as the date of the last specification release. A release had been targeted for December 2026, and the proposal moves it to March 30, 2027, which is the last Tuesday of March. That date is subject to confirmation in the transition calendar. This first cycle has no fresh planning phase, because it uses the planning completed in August 2026.

**Step 2: apply the overlap rule.** Planning for the following release starts 2 months before the current one ships, during its stabilization, which is 8 months ahead of the following release. On the current release day that planning ends and the new cycle's review window opens, the period in which Core Maintainers review proposals.

**Step 3: match the rule to the stated dates.**

| Release | Planning begins | Relation to the prior release |
| - | - | - |
| September 2027 | Late January 2027 | 2 months before the March 2027 release |
| March 2028 | Late July 2027 | 2 months before the September 2027 release |

Later cycles follow the full recurring calendar.

**Result.** The contributor can expect the September 2027 cycle to be planned from late January 2027 while the March release stabilizes, with its review window opening on the day the March release is published. Exact dates come from each cycle's published calendar, which the release managers confirm.